Two things persuaded Rakuten's leadership that its development process could be transformed, according to Anthropic's customer case study. One was Anthropic's commitment to responsible AI, which aligned with Rakuten's own values. The other was a test result: 99.9% numerical accuracy against the reference method for an activation vector extraction method implemented in vLLM, an open-source library, over a seven-hour session. The tool that produced that implementation was Claude Code.